**Q: I'm new to Claude plugins, so forgive the basic question. My understanding is that "Bolta for Social Media checks" comes with a skill that makes Claude ask me before it does anything I can't take back in Bolta. Is that about right?**

Yes, that's about right, though the wording is wider. The "Bolta for Social Media checks" plugin includes a skill named `bolta-checks`, shown under "What's included" on its listing in the Claude plugin marketplace. The skill's description reads: "Ask the user before any Bolta action that is public, approved, turned down or final." Final actions are one of four categories there. The skill also tells Claude to ask you first when a Bolta action is public, is an approval, or turns something down.